Consider a Claude Managed Agents agent that compiles code and edits files, where the team wants that work done on machines it controls. The team should create the agent's environment with `config.type: "self_hosted"` instead of `config.type: "cloud"`, the type under which Anthropic provides the container. Files in the sandbox and traffic leaving it then remain on the team's side. Anthropic's control plane continues to receive each tool's input and output, however, and `web_search` and `web_fetch` calls are still carried out by Anthropic's servers.